The `anthropic-fast-*` response headers report rate limit status for fast mode, the Claude Platform option for higher output tokens per second. `anthropic-fast-input-tokens-limit` gives the maximum fast mode input tokens per minute, `anthropic-fast-input-tokens-remaining` gives how many are left, and `anthropic-fast-input-tokens-reset` gives the time that limit resets. The headers `anthropic-fast-output-tokens-limit`, `anthropic-fast-output-tokens-remaining`, and `anthropic-fast-output-tokens-reset` do the same for output tokens. The Rate limits page in the Claude Console also shows fast mode rate limits.